`injection_location` is an attribute of `auth.environment_variable` on the `anthropic_beta_vault_credential` resource in the Anthropic Terraform provider. It sets where in the outbound request the secret value may be substituted. Two booleans control it: `body` substitutes when the placeholder appears in the request body, and `header` substitutes when it appears in a request header value. `body` defaults to `false` when `header` is `true`, and `header` defaults to `false` when `body` is `true`.

```terraform
injection_location = {
  header = true
}
```